**Q: Resending the original body with the credit token usually works for us. Why does it fail whenever server tools were involved?**

When server tools ran before the refusal, fallback credit (a Claude Platform beta, `fallback-credit-2026-07-01`) won't redeem the token on a plain resend. The retry gets this 400:

```text
fallback_credit_token: this token must be redeemed by continuing the partial response (append the assistant content from the refusal)
```

Continue the partial response instead: append the assistant content from the refusal to the request and send it with the token.

One exception matters. If the request also set an output format or forced a tool, neither retry form can redeem the token. Discard it, and remember that retrying without it runs and bills the server tools again.